`/big-bets` is a Claude Code command that finds high-value work. It requires auto mode and reports `/big-bets needs auto mode` without it. It also requires a Max, Ultra, or Enterprise plan or a Premium Team seat, and a Standard seat gets `/big-bets isn't available on Standard seats`. Organization controls can block it too. Those cases appear as `Ask your admin to turn on /big-bets` or `Your organization doesn’t allow this upload`.